Darnell, a data engineer, has a weekly reporting job with several loose parts: a cleanup script, a document explaining the table columns and a report template. He keeps them in three places and hands each to his AI agent separately.

An Agent Skill can hold them all in one folder. In the Agent Skills format only `SKILL.md` (metadata plus instructions) is required, and the folder may optionally bundle more:

```
weekly-report/
├── SKILL.md          # Required: metadata + instructions
├── scripts/          # Optional: executable code
├── references/       # Optional: documentation
├── assets/           # Optional: templates, resources
└── ...               # Any additional files or directories
```

Darnell's cleanup script goes in `scripts/`, the column guide in `references/` and the template in `assets/`. If he has material that fits none of these, he can add other files or directories too.